**How many roles one request returns**

Up to 500 roles come back by default from a single call that lists an organization's roles in the Claude Compliance API. A client can lower that ceiling as far as 1 or raise it as far as 1000. The control for this on the List Compliance Roles endpoint is the optional query parameter `limit`, shown here at its maximum:

```
GET /v1/compliance/organizations/{org_uuid}/roles?limit=1000
```